Your agent needs the tools of a private MCP server, say one that fronts a database, and you would rather not set up an MCP tunnel for Anthropic to reach it. If the Claude Managed Agents session runs in a self-hosted sandbox (beta), the worker process executing its tool calls on your infrastructure can present those tools itself, together with any others you have built. The feature to use is custom tools in self-hosted sandboxes.